`processed_at` and a top-level `id` are both missing from the two live-preview events of Claude Managed Agents, `event_start` and `event_delta`, which stream while the model is still generating. Their sole identifier is borrowed from the event that they preview. It shows up in three places with an identical value: `event.id` inside `event_start`, `event_id` on every `event_delta`, and `id` on the buffered event that arrives once the model request has finished.